A local screen share in the Zoom Video SDK for Web can be ended by force rather than by the person sharing. The SDK tells the app why through a value of type `PassiveStopShareReason`, passed directly as the handler's payload, with `'PrivilegeChange'` and `'AnotherShareStarted'` among the possible reasons. The event for a forced stop is named `passively-stop-share`.

```typescript
client.on('passively-stop-share', (payload: PassiveStopShareReason) => {});

// Reasons: 'PrivilegeChange', 'AnotherShareStarted', etc.
```